**I'm pretty new to Claude Code and I can't tell whether my problem is the network or something else. Is there a built-in check that tells me if it can even reach the API?**

There is one in Claude Code 2.1.331. Run the diagnostic command:

```bash
claude doctor
```

That version added an API connectivity section to the command's report. The section tells you whether the API can be reached and includes either the HTTP status or the error. Sometimes the check isn't run at all, and in that case the section says why the connection wasn't tested.